**Troubleshooting: jobs went quiet after an environment cleanup**

*Symptom.* Old environments were archived, and a Claude Managed Agents scheduled deployment (beta) has produced no new session since. The session list offers no clue, since nothing was created.

*Where to look.* Deployment run records exist for this case. The platform writes one for every trigger attempt, so a rejected attempt can be audited even though it has no session. Ask for failures only by adding `has_error=true`:

```bash
curl -fsSL "https://api.anthropic.com/v1/deployment_runs?deployment_id=depl_01xyz&has_error=true" \
  -H "x-api-key: $ANTHROPIC_API_KEY" \
  -H "anthropic-version: 2026-10-21" \
  -H "anthropic-beta: managed-agents-2026-04-01"
```

*What confirms the cause.* A run blocked by an archived environment looks like this:

```json
{
  "type": "deployment_run",
  "id": "drun_01abc124",
  "deployment_id": "depl_01xyz",
  "trigger_context": { "type": "schedule", "scheduled_at": "2026-05-09T00:00:00Z" },
  "session_id": null,
  "error": { "type": "environment_archived_error", "message": "environment `env_01abc` is archived" },
  "agent": { "type": "agent", "id": "agent_01ghi789", "version": 3 },
  "created_at": "2026-05-09T00:00:01Z"
}
```

The null `session_id` shows that no session was created, `error.type` gives the category of rejection, and `error.message` names the archived environment. The `trigger_context` identifies which scheduled slot was lost, while `agent` records the agent ID and version involved.

*Sharing the evidence.* A colleague needs only the `drun_` ID to see the same record. `GET /v1/deployment_runs/{deployment_run_id}` returns it over HTTP, and `client.beta.deployment_runs.retrieve(run_id)` does so in the Python SDK. If the alert began as a `deployment_run.*` webhook event, the ID to use is in the event's `data.deployment_run_id`.